**Seeing an agent in the dashboards you already have**

Mei administers monitoring for a game studio. A team is moving its agent to the Claude Agent SDK for Python, and she was planning a custom log shipper to get its activity into Grafana. Tracing in the SDK is native to OpenTelemetry (OTel), so it plugs into an existing stack such as Grafana, Datadog, Honeycomb or Langfuse. The SDK shares the Claude Code runtime, which exports OTel metrics and events when enabled:

```bash
export CLAUDE_CODE_ENABLE_TELEMETRY=1
export OTEL_METRICS_EXPORTER=otlp
export OTEL_LOGS_EXPORTER=otlp
export OTEL_EXPORTER_OTLP_PROTOCOL=grpc
export OTEL_EXPORTER_OTLP_ENDPOINT=http://your-collector:4317
```

Every tool call and API request emits an event tagged with a `prompt.id`, which ties activity back to the originating prompt. Telemetry is optional, and the agent runs identically with it on or off. For per-turn cost and token usage, the developers need no extra wiring: every `ResultMessage`, the last event yielded by `receive_response()`, carries `.total_cost_usd` and `.usage`.